**Correct server name in the README, yet no ownership match**

A period placed directly after the server name, as in `…/azure-devops-mcp.`, is enough to stop the MCP Registry from matching the ownership string in a PyPI or NuGet README. The registry for Model Context Protocol (MCP) servers, currently in preview, needs one of four things after the name: a newline, whitespace, an HTML tag or `-->`. This is the boundary requirement of the `mcp-name:` token, and giving it a separate line or wrapping it in a comment satisfies it.

```markdown
<!-- mcp-name: io.github.username/azure-devops-mcp -->
```